While wiring a Claude login into a knitting pattern store, a developer writes a branch for `email_verified` being `false` and links accounts in every other case. In Sign in with Claude (a Beta Service), that branch never runs: this ID token claim is either `true` or absent.

The claim matters when the token's `sub`, the user's identifier for this app, is new and an existing account has the same email address.

- **`email_verified` is `true`:** use that account. The shopper doesn't need to log in to it.
- **`email_verified` is absent:** require one login to that account to prove ownership. This holds even if the browser is already logged in to it. If the shopper logs in to a different account, don't link it.

The code should test for `true` and send a missing claim down the path that requires a login.